An overnight job that captions photos for an auction house runs on the lead developer's own key, and she is moving to another company. A personal key stops working when its user is removed from the organization, so the job needs an identity that isn't a person.

Claude Platform provides that as a service account, a non-human identity whose ID begins with `svac_`. Two kinds of credential act as one: service account keys and Workload Identity Federation tokens. A service account key keeps working after the user who created it is removed, and stops if its service account is archived.

To create and manage service accounts through the Admin API, send an access token with the `org:admin` scope in the `authorization: Bearer` header. These endpoints accept nothing else, so a Console Admin API key (`sk-ant-admin...`) won't do. A user needs the admin role to obtain the token.